The `user_profile_id` argument in the Claude SDKs and the `ant` CLI (cased to match each SDK) attributes a request to an end customer's user profile. Over HTTP the ID is the `anthropic-user-profile-id` header, sent on every request for that customer. Amazon Bedrock differs: the ID is a top-level `user_profile_id` body field, to be sent only on models and endpoints that take it, because others can return a 400. Python on the Claude API, with `profile` returned by `client.user_profiles.create`:

```python
message = client.messages.create(
    model="claude-opus-5-6",
    max_tokens=16000,
    messages=[{"role": "user", "content": "Hello"}],
    user_profile_id=profile.id,
)
```